**Q: If the rebalance review drafts a plan, the executive summary just points to it and doesn't pitch it, correct?**

A: Correct. When the portfolio-rebalance-review skill in Anthropic's Claude for Financial Advisors plugin has produced a draft rebalance plan in Step 4, the Executive Summary at the top of the review file says that the plan follows and which sleeves of the allocation it addresses. It says nothing about how well the changes would work or what they would cost. The summary is written for the advisor. If the advisor wants to share any of it with a client, the skill says to run that material through /compliance first.